**How do I stop overlapping text and cut-off edges in designs from Claude?**

*Want fewer revision rounds on print layouts.*

Add audit instructions, meaning explicit layout checks for Claude to run, to your initial prompt. This wording works for a business card or flyer:

> "Make sure no elements overlap, nothing extends past the bleed area, all text stays within safe margins, and the QR code has clear space around it."

A line like that prompts Claude to review its work thoroughly on the first attempt, which reduces the need for revisions. The timing matters: the goal is to prevent layout issues upfront, so include the checks in the first request for the brand assets.